**`anthropic-workspace-id` on Claude Platform on AWS**

`anthropic-workspace-id` is the request header that identifies the workspace in the List Events call on Claude Platform on AWS. List Events is the Claude Managed Agents beta endpoint that returns a session's events. In curl, the header takes its value from an environment variable:

```bash
-H "anthropic-workspace-id: $ANTHROPIC_AWS_WORKSPACE_ID"
```

It is sent together with the `anthropic-version` and `anthropic-beta` headers and the AWS SigV4 credentials.